**Recording Claude Code sessions in PostHog LLM Analytics**

Someone who wants their Claude Code sessions captured to PostHog LLM Analytics has a way to do it from the Claude plugin marketplace on claude.com. Session capture is an option, not a requirement, and the marketplace wording is "Optionally capture Claude Code sessions to PostHog LLM Analytics." The plugin offering this capability is the PostHog plugin for Claude Code.